**How Anthropic SDK spans reach an observability platform**

Spans that describe Claude requests made through the Anthropic SDK travel in two stages. First they are emitted inside the developer's application, by the SDK. Then they are sent onward to the observability platform, and the component that performs this delivery is the application's own OpenTelemetry exporter. Getting Anthropic SDK spans into a platform therefore depends on the exporter that the application has set up.